**Keeping Claude API costs optimized after the first round of tuning**

Savings on the Claude API need upkeep, because a changed workload, a newly shipped model or a larger set of test cases can alter which setup is cheapest at the required pass rate. To notice this, a team continues scoring quality with its eval and continues recording what each task costs in dollars. When one of those conditions moves, it compares its candidate configurations again. That repeated comparison is the sweep, and rerunning it is the advice that closes the Claude Cookbook's cost optimization guide of August 9, 2026.